**Base classes for a driver written with `async def`**

Every service at a genealogy startup is asynchronous Python. The team is now writing a driver, the code that operates a browser or desktop for Claude, so an agent can search parish-record websites and enter results in a desktop family-tree program. They considered wrapping blocking code in threads to make it fit.

Anthropic's Python SDK has async versions of both toolset classes:

- `BetaAsyncAbstractBrowserToolset20260801` is the async class for the browser toolset, which lets Claude navigate, read and interact with webpages.
- `BetaAsyncAbstractComputerToolset20260801` is the async class for the computer toolset, which gives Claude desktop screenshots plus mouse and keyboard control.

Both toolsets are in beta, work with the Messages API, and are not available in Managed Agents. The Python browser and computer toolset guides in the anthropic-sdk-python repository on GitHub cover the async classes. The team still supplies the browser and the desktop.